**Decision Guide: REST API, Events or Zoom MCP**

The choose-zoom-approach skill, part of the partner-built Zoom plugin in Anthropic's knowledge-work-plugins repository, guides Claude in picking a Zoom surface, meaning one of Zoom's APIs, SDKs or other integration routes. These questions follow its guidance for backend and AI-agent work.

**Is the job deterministic backend automation, account management, reporting or a scheduled job?** The skill names the Zoom REST API as the primary surface for all four.

**Do events need to be delivered to a backend?** Webhooks or WebSockets is the skill's answer, and its table lists the two as alternatives for that problem type.

**Will an AI agent run tool workflows over Zoom data?** Zoom MCP is the primary surface in that case.

**Can Zoom MCP alone stand in for backend automation?** A guardrail in the skill forbids that advice: "Do not replace deterministic backend automation with MCP-only guidance."

**What if the user needs both stable system actions and AI-driven discovery?** The skill prefers a hybrid design, written as:

```
rest-api + zoom-mcp
```

**How many surfaces should a design include?** The skill's principle is to choose the smallest correct surface and then add only those supporting pieces that are actually required. A project consisting solely of scheduled reports therefore maps to the REST API, and a project consisting solely of agent tool workflows maps to Zoom MCP. The preference for the hybrid applies when both needs are present together.